`token_endpoint`, `client_id`, `scope`, `refresh_token` and `token_endpoint_auth` are the five keys that fill the `refresh` block of an `mcp_oauth` credential, the OAuth credential for an MCP server kept in a Claude Managed Agents (beta) vault. The last key holds an array of its own, with a `type` such as `client_secret_post` and the `client_secret`. A Slack example for the Anthropic PHP SDK, placed inside the credential's `auth` array:

```php
'refresh' => [
    'token_endpoint' => 'https://slack.com/api/oauth.v2.access',
    'client_id' => '1234567890.0987654321',
    'scope' => 'channels:read chat:write',
    'refresh_token' => 'xoxe-1-...',
    'token_endpoint_auth' => [
        'type' => 'client_secret_post',
        'client_secret' => 'abc123...',
    ],
],
```